The `oauth_scope` field of a Claude API federation rule decides whether an OAuth token is enough to manage that rule, archiving included. With an OAuth token, you can manage rules whose `oauth_scope` is `workspace:developer` or `workspace:inference`. Rules with any other scope may need a Console session. The constraint applies to the beta Archive Federation Rule endpoint, `POST /v1/organizations/federation_rules/{federation_rule_id}/archive`, whose caller holds a token with the `org:admin` scope.